**Deploying Canopy (Path A) in riv2025-long-horizon-coding-agent-demo**

Canopy is the demo app in Anthropic's archived riv2025-long-horizon-coding-agent-demo repository. Its CLAUDE.md has Claude Code walk the user through deployment interactively: deploy the infrastructure, get the ECR URI, log Docker in to ECR in us-east-1, build and push the image, update the runtime, wait for it, and reset state.

```bash
make deploy-infra
make show-config
aws ecr get-login-password --region us-east-1 | docker login --username AWS --password-stdin <ECR_URI>
docker build --platform linux/arm64 -t <ECR_URI>:latest .
docker push <ECR_URI>:latest
make update-runtime-env
make get-runtime
make reset
```

The `make get-runtime` step is repeated until the output shows `"status": "READY"`.